Stripped thinking, on the Claude API, is thinking from earlier turns that the model removes from the context. Claude Haiku 4.5 is one model that does this by default, keeping only the turn in progress. Once stripped, the thinking has no effect on limits or cost: it isn't counted toward `max_tokens`, it takes no part of the context window, and it isn't billed in that request.